**Request parameter deprecation: cause and consequences**

Request parameter deprecation happens occasionally on the Claude API, when Anthropic finds that a parameter no longer applies to current models. Two things can follow. A newly released model can reject the parameter. A new API version can remove it, and that removal reaches every model. `temperature`, `top_p` and `top_k` illustrate both: Claude 4.7 and later models and Claude Mythos Preview return a 400 error for non-default values on earlier versions, and API version `2026-10-21` removes the three altogether.